**Office hours transcript: vaults and tunneled MCP servers**

A student is attaching an internal ticketing MCP server to a Claude Managed Agents session through an MCP tunnel, a research preview feature of Claude Platform.

**Student:** The tunnel has a token and a certificate. Why does my server still want its bearer token?

**Instructor:** Because the tunnel only delivers traffic to the upstream MCP server. It does not authenticate to it. If the server expects OAuth or a bearer token, you supply that separately.

**Student:** Where?

**Instructor:** In the Claude Console's Create session dialog box, the server has a card. Click **Connect** there and save the credential in a vault, which is where credentials for the session are held.

**Student:** My card says **Needs vault**, with no **Connect**.

**Instructor:** Then go to **Credential vaults** and add a vault holding a credential for the URL shown on the card's **Resolves to** line. Had your server needed no authentication, you could ignore either label.

**Student:** Two vaults are listed now, and the session uses only one.

**Instructor:** Remove the unneeded one under **Credential vaults**. Since a vault remains, tick the checkbox that confirms you are authorized to use it. Then click **Create session**, and the Console saves the new agent and opens the session.

**Student:** Does an open session prove that the server is reachable?

**Instructor:** Test it. Ask the agent to use one of the ticketing server's tools. When the connection works, the session shows a tool call with its result after it.